**Half of the job ads that we parse omit the salary. How should a schema for Claude Sonnet 5.6 express "may be absent"?**

Permit `null` in the schema itself. One way is an `anyOf` with a null branch on the salary field:

```json
{ "anyOf": [{ "type": "string" }, { "type": "null" }] }
```

With structured outputs or strict tool use on Claude Sonnet 5.6, a schema that demands a value missing from the input text leaves two bad outcomes: the model can make up a salary, or the response can fail to match the schema. Telling the model in the prompt to write `null` isn't enough to prevent this, so change the schema for each value that an ad might lack.